**Q: We have a hard limit on how many user-uploaded images a Claude API request can carry, so our client has to drop old ones. How do we limit the damage to preserved thinking?**

Two design choices help. First, make the stripping a deterministic function of the append-only history, so the same stored history always loses the same images. Second, when you cross the cap, strip down to the cap minus a headroom. A crossing then happens once every N images, not on every request.

This reduces how often you pay without removing the cost. On models with preserved thinking, thinking blocks are checked against earlier messages, so each crossing remains an edit that costs the reasoning after it. Use a client-side cap only if unavoidable; downscaling at ingestion and returning images inside `tool_result` are both preferred.